**The server denied a call under `auto` that I actually wanted. Can my client approve it anyway, and is the session dead now?**

Your client can't overturn it, but the session is fine. In Claude Managed Agents (beta), the `auto` permission policy has the server evaluate each tool call, and a call it rates as high-risk is denied with no client override.

The agent learns of the denial through an error tool result. Its `is_error` field (`isError` in Java and PHP, `IsError` in C# and Go) is `true`, and its content follows this template:

```
Permission to use {tool_name} has been denied.
```

For `bash`, that reads `Permission to use bash has been denied.` The session keeps running after the denial.